A game studio's localization vendor is automating client onboarding. Its draft pipeline switches on a client's Google Cloud bucket the instant the client reports that the Terraform run finished. The developer wonders whether a pause belongs there.

It does. For a customer's Google Cloud Storage bucket under Enterprise Frontier Safeguards (EFS), in beta on Claude Platform, the grants created by the setup need time to take effect. After the customer confirms that they ran the setup, the vendor waits 10 minutes. The wait applies to both methods: in the Claude Console it comes before clicking **Test setup**, and with the Admin API it comes before activating the customer's bucket. So the pipeline should record the studio's confirmation, hold for 10 minutes, and then send the activation call. This wait is part of the Google Cloud Storage procedure specifically.